**Worked example: a batch of scans in GetSearchablePDF**

Suppose a researcher has six scanned PDFs of old meeting minutes and wants to find every mention of one project name, then copy the relevant paragraphs into notes. GetSearchablePDF, a connector in the Claude marketplace, is built for this kind of file. It gives scanned PDFs a text layer, which is what allows their text to be searched, selected and copied, and the conversion happens within the chat.

The researcher attaches the six PDFs and asks Claude to make them searchable. Six is under the limit of 10 files at a time. A panel in the conversation reports progress, and afterward it offers a Download button for each file, six buttons in this case. With the searchable versions downloaded, the researcher can search for the project name and select the paragraphs to copy. Pages saved as PNG or JPEG images would also qualify, since GetSearchablePDF adds a text layer to those formats too.

The request in this example is made in ordinary language, by asking Claude. The connector itself provides five tools: `searchable_pdf_convert`, `searchable_pdf_pages_left`, `searchable_pdf_prepare_upload`, `searchable_pdf_redo_with_ocr` and `searchable_pdf_status`. OCR, in the fourth of those names, abbreviates optical character recognition.